Olu has inherited a shell script that posts to a path ending in `/action_urls` for one user profile on the Claude API, and his job is to port it into a Go service. He scanned the methods directly on `client.UserProfiles`, saw only New, Get, Update, List and Delete, and found nothing that matched the path.

The matching call in the Anthropic Go SDK (anthropic-sdk-go) sits one level deeper. `client.UserProfiles.ActionURLs.New` creates an action URL for a user profile by sending POST /v1/user_profiles/{user_profile_id}/action_urls. It takes a context, the profile ID as a string, and an `anthropic.UserProfileActionURLNewParams` value.

```go
// params is an anthropic.UserProfileActionURLNewParams.
actionURL, err := client.UserProfiles.ActionURLs.New(ctx, userProfileID, params)
if err != nil {
	return err
}
```

The result is a `*anthropic.UserProfileActionURL`. `New` is the only method on `ActionURLs`, so Olu has no Get, List or Delete call to port there.